An administrator who configures Claude Desktop on 3P for Microsoft Foundry through configuration keys provides one credential source and no more, choosing among a shared API key, in-app Entra ID sign-in and a credential helper. The resource name has to be supplied as well, since the app builds the endpoint `<resource-name>.services.ai.azure.com` from it. Microsoft Foundry itself is selected as the provider by giving the key `inferenceProvider` the value `foundry`.